**Timeline of INC-2001, a fictional incident in the On-Call Kit**

The On-Call Kit (GitHub repository anthropics/oncall-kit) is Anthropic's reference implementation for putting Claude in a team's incident channel. It is not maintained and does not accept contributions. Among its files are invented incident threads that serve as test fixtures, stored in `test-fixtures/corpus/threads/`. The thread `INC-2001.md` is dated 2026-05-04 and carries the heading label "FICTIONAL — test fixture", so the people and events below are made up.

- **02:17.** Jordan Lee tags @ci-oncall. Jordan's pull request deleted a test on purpose, yet continuous integration (CI) still passed. Something is skipping tests silently, and Jordan can see no alert.
- **Pickup.** Priya Shah takes the incident.
- **First guess.** Priya suspects runner capacity and drops the idea because `runner.available` is flat.
- **Scoping.** She compares the failure rate per pipeline over 6 hours with the day before:

```
sum(ci.test.failures) by (pipeline)
```

- **Timeline check.** She looks at the releases feed and at merges to `ci/` paths over the last 2 hours.
- **Log reading.** She pulls a single complete failure log from the log store and reads all of it instead of relying on the summary.
- **Root cause.** After a lint rule change, the skip-filter config began matching more than it should have, and the executed-test count fell.
- **Fix.** Priya posts that the filter change is reverted and the count has recovered, and asks Jordan to do the revert.
- **+34m.** Metrics are back at baseline, and Priya resolves the incident.